A request to create a Claude Managed Agents (beta) session can be rejected because an MCP server's host does not appear in the environment's `allowed_hosts`. Updating a session's `mcp_servers` triggers that same verification. For a server you operate or trust, adding its host to the list satisfies the check. This behavior applies in a `limited` environment while `allow_mcp_servers` is off, its default state.